Cloud gateway sign-in errors in Claude Code include three messages:

- `Not signed in to the Cloud gateway — run /login.`
- `Administrator policy requires a Cloud gateway sign-in on this machine`
- `Managed settings on this machine configure a Cloud gateway sign-in; run interactive /login to authenticate.`

The first and third name the `/login` command as the step to take, and the third specifies that it be run interactively.